# How to compare gene expression between groups with Claude Science

Claude Science, once added in Claude, shows results in interactive viewers next to the chat, where you can explore them and ask Claude questions. Use a computer for these steps.

1. **Attach your data.** Add your counts or your test results to a chat.
2. **Ask the question.** Ask Claude which genes or pathways differ between your groups. The same approach works for comparing proteins.
3. **Open the result.** Select it in Claude's answer to open the gene expression viewer.
4. **Pick a view.** All four views present the same results from a different angle:

| Your question | View | Notes |
| - | - | - |
| What are the top genes' levels in each sample? | **Heatmap** | Needs your counts |
| How much does each gene change, and how strong is the evidence? | **Volcano** | Drag the cutoffs to change which genes pass |
| What are this gene's fold change and adjusted p-value? | **Genes** | Look up the gene |
| Which sets of related genes change together? | **Pathways** | Shows gene sets |

5. **Track a gene.** Search for it to follow it as you move between views.
6. **Save what you need.** For an image of the view, select the download icon inside the viewer, which produces a PNG. For the data file, select the download icon at the top of the panel.

Your sample names and gene levels are included in these saved files. Look them over before you share the chat or share a single result from it.